When the previous answer was hard to follow, Unpaid Intern, a Claude marketplace plugin billed as a free second brain for work, offers a way to have it explained again. The new explanation treats the user as someone who lost the thread. According to the plugin's listing, the command for this is `/bro`.